Every Friday, sales managers who use a pipeline-tracking product type a long paragraph asking Claude for the same summary. Some keep that paragraph in a note and paste it in. Lena, who builds the product's Claude plugin, would like them to start the job by name.

A command fits this need. Commands in a Claude plugin are named actions that people run themselves, and they look like this:

```
/your-plugin:weekly-report
```

They suit tasks that people start deliberately rather than describe. The Friday summary is such a task, since the manager already knows exactly which action is wanted. Lena adds a command for it to the plugin, and managers run it themselves.

Commands are optional. A plugin with only an MCP connector or only skills is complete without them, so Lena adds commands only for tasks of this kind.